**Moving Zoom audio into Deepgram and reading the text back**

Audio goes in, text comes out, and the link is ended on leave: that is the data flow in the Deepgram example of the Zoom plugin's RTMS skill in anthropics/knowledge-work-plugins. Each buffer from `client.onAudioData` is handed straight to Deepgram. Recognized text sits in the first alternative of the result's channel and is logged only when it is not empty. The calls that do this work are `connection.send(buffer)`, `connection.on("Results", ...)` and, inside `client.onLeave`, `connection.finish()`.

```javascript
client.onAudioData((buffer, timestamp, metadata) => { connection.send(buffer); });
connection.on("Results", (data) => {
  const transcript = data.channel.alternatives[0].transcript;
});
client.onLeave(() => { connection.finish(); });
```